A data analyst wants Claude to pause and weigh what a query returned before writing its conclusion. His workaround is an extra prompt after every lookup that says "now reflect on this output".

Claude Sonnet 5.5 on the Claude API can do this natively through interleaved thinking, meaning it may think before its first tool request and again after it reads tool results. It comes with adaptive thinking and needs no beta header. In the Claude Cookbook example, the follow-up response to the tool results held a new `thinking` block followed by a `text` block with the final answer. The follow-up call in the Anthropic Python SDK, where `full_conversation` includes the unchanged assistant turn and the tool results:

```python
response = client.messages.create(
    model="claude-sonnet-5-5",
    max_tokens=16000,
    thinking={"type": "adaptive", "display": "summarized"},
    output_config={"effort": "xhigh"},
    tools=tools,
    messages=full_conversation,
)
```

Adaptive thinking may skip thinking on easy requests at lower effort; `"xhigh"` made the small examples produce thinking blocks reliably.